**Stopping, opening, and leaving a fork from the keyboard**

To stop a running fork in Claude Code, meaning a subagent that inherited your conversation, select its row in the panel below the prompt with `↑` or `↓` and press `x`. The same key clears the row of a fork that has stopped running. It only types a character into the prompt, however, when the main session row is selected or when the selected fork's transcript is the one you opened. To read a fork's transcript and message it, press `Enter`. To get back to the prompt input, press `Esc`.